# Code review: a LiteLLM route from Claude's Office add-ins to Microsoft Foundry

An administrator submitted this `config.yaml` for LiteLLM, a third-party proxy that Anthropic does not endorse, maintain or audit. It is meant to carry Claude for Microsoft 365 add-in requests to Microsoft Foundry (formerly Azure AI Foundry).

```yaml
model_list:
  - model_name: claude-opus-4-7
    litellm_params:
      model: azure_ai/claude-opus-4-7
      api_base: https://your-resource.services.ai.azure.com/anthropic
      api_key: os.environ/AZURE_API_KEY

litellm_settings:
  drop_params: true
```

**Blocking: no master key.** A LiteLLM proxy without a master key accepts all requests unauthenticated. Add `general_settings`, and set `LITELLM_MASTER_KEY` in the environment before the proxy starts.

**Change: missing header.** Anthropic's example Foundry route also passes the Azure key as `x-api-key` under `extra_headers`.

```yaml
model_list:
  - model_name: claude-opus-4-7
    litellm_params:
      model: azure_ai/claude-opus-4-7
      api_base: https://your-resource.services.ai.azure.com/anthropic
      api_key: os.environ/AZURE_API_KEY
      extra_headers:
        x-api-key: os.environ/AZURE_API_KEY

litellm_settings:
  drop_params: true

general_settings:
  master_key: os.environ/LITELLM_MASTER_KEY
```

The `drop_params: true` and `master_key` settings are identical in the example files for Amazon Bedrock and Vertex AI.

**Note: the gateway does not change the data terms.** On Foundry, reached directly or through a gateway, Anthropic operates the Claude models as an independent processor for Microsoft, and Anthropic's data use terms apply. Please record which hosting type this deployment uses:

- **Hosted on Azure.** Anthropic processes prompts and completions on Azure infrastructure and stores retained content there. Retained content includes what Anthropic's safety systems flag for Anthropic to review. Operational data containing no prompts or completions, such as safety classifier scores, identifiers, and usage and billing data, is stored on Anthropic's systems outside Azure.
- **Hosted on Anthropic.** Prompts and responses are processed on Anthropic's infrastructure.